A payroll-summary agent shows "not started" for any server-side step lacking a result. Yet one such step is a script Claude wrote to total timesheets, and it has plainly begun, since it is asking for an employee's hours.

The agent uses programmatic tool calling on the Claude API, where code running in the `code_execution` tool calls the developer's client tools. In that setup, an unresolved `server_tool_use` block next to a client `tool_use` block does not indicate a deferred tool. The `tool_use` block came from the running code, not from Claude directly, and its `caller` field names the `code_execution` block that called it. The code has already started and is paused, waiting for `tool_result` blocks.

Sending those results resumes the execution instead of starting a deferred tool. The request also passes back the `id` from the response's `container` field.